A paid request to print a run's plan can fail even when the run has ended and the session is still available. In Claude Managed Agents (beta), the Claude API keeps no readable copy of a dynamic workflow, so the agent rebuilds the text from what remains in its context. Compaction may have removed it. The warning sign can be spotted before the request is sent: look through the primary thread's events, after the run's start, for `agent.thread_context_compacted`.